**Q: I assumed a request has to generate at least one token to keep the 5-minute prompt cache alive. Would asking for zero output work?**

Yes, a request with `max_tokens: 0` refreshes it. Anthropic tested this three times each on Claude Fable 5.1, Claude Opus 5.5, Claude Sonnet 5.5, and Claude Haiku 5.5, using a 10,000-token system prompt. Sent 4 minutes after the cache write, the `max_tokens: 0` request produced no output, read the full entry, and wrote nothing. A follow-up request 8 minutes after the write still read the entire entry. When the zero-token request was omitted, the 8-minute request read nothing from the cache and wrote the prefix again in all 12 trials.